Two requests land on an operations manager's desk the same morning. An intern should have no usage credits at all, and the head of research should have no cap. The manager's first attempt at a third person's limit, `"499.99"`, was rejected with a 400.

All three cases turn on the `amount` field of `POST /v1/organizations/spend_limits` in the Claude Enterprise Admin API, which is in public beta for Enterprise organizations with usage credits enabled and needs the `write:spend_limits` scope. `amount` is a non-negative integer written as a decimal string, in minor units. Negative, fractional or otherwise invalid strings return 400.

For the intern, `"0"` disables usage credits:

```json
{"scope": {"type": "user", "user_id": "user_01AbCdEfGh"}, "amount": "0"}
```

For the research head, sending `"amount": null` removes the limit and leaves spending unlimited. The rejected value should be resent in minor units, which for USD is `"49999"`.